**Waits in an async tool loop end when the user writes**

An async tool loop on the Claude Messages API waits in two situations. One is a hold, where Claude has called the wait tool and the application leaves the call unanswered. The other follows a turn that Claude ended while a call was still running. If the loop accepts new user messages, an incoming message should stop the waiting in both. The reference Python loop lacks this, since it takes one message only. It declares the wait tool like this:

```python
{"type": "wait_20261101", "name": "wait", "max_wait_seconds": MAX_WAIT_SECONDS}
```

`MAX_WAIT_SECONDS` is 600 there.